**Making the import tool available on staff laptops**

A university's desktop engineer, Hannah, has installed Claude Desktop on 3P, which routes model inference through a third-party provider the university configures. Faculty coming from Claude Enterprise ask how to bring their old chats along.

They need the import wizard, which is off until an admin turns it on. The method depends on how Hannah delivers settings. In the Enterprise Admin Console, she goes to Capabilities > Claude.ai data import and turns on Enable import. With MDM or a bootstrap server, she sets `enabled` to `true` under `claudeAiImport`. An Owner or Primary Owner must also turn on "Allow members to export their own data" in claude.ai before history can come over.

Faculty then go to Settings > Import & export in Claude Desktop and click "Import…" to open the wizard.